The host api.wingspan.app is what the Wingspan plugin for Claude connects to. In the plugin's Claude marketplace listing, that address appears under "What's included", next to the connection entry, which comes first in the list, ahead of components such as checking-payments and finding-contractors. The entry is the plugin's connector, and it is named Wingspan.